A mistyped or otherwise incorrect key stops a request to Claude in Microsoft Foundry at authentication. To rule this out, open the Foundry portal, go to **Build** > **Models**, select the deployment, and read the key from its **Details** tab. Verifying that the application uses that exact value is the fix to try when the response is `Invalid API key` or `401 Unauthorized`.